# Troubleshooting Claude Code: Missing Hooks, Ignored Fields and Lost Skills

These entries cover Claude Code 2.1.296 (October 9, 2026) and 2.1.299 (October 14, 2026). Confirm your version with `claude --version`.

**An enabled plugin's hooks never run.**
Open `/plugin`. Version 2.1.296 added a note there on any plugin whose hooks are left out because a second enabled plugin shares its name.

**A field in a custom agent file seems to have no effect.**
Start Claude Code with `--debug`. Since 2.1.296, the debug output has named unrecognized frontmatter fields in custom agent files and offered a hint when the cause is probably a typo.

**The session pauses and you suspect a hook.**
The same flag helps here. In 2.1.296, command hooks on tool calls, prompts, SessionStart and Stop began logging four details when they finish: command, plugin, outcome and duration. Compare the durations to find the slow one.

```bash
claude --debug
```

**A dim "Not run" row appears in auto mode.**
The row means that the tool call was not run because auto mode's check had no usable answer. Before 2.1.296, this case showed as a red error, so the dim row is a new display for the same situation.

**Claude lost track of your skills after compaction.**
Compaction condenses a long conversation. Run `/reload-skills`, which sends Claude the full skill list again. Version 2.1.299 updated the command to state that it re-sends the list and that this is how skills come back after compaction.